**Q: We kicked off a directory resync and I can see that it started, but how do I find out whether that particular run worked?**

Match on `resync_uuid`. The Compliance API activity feed (GET `/v1/compliance/activities`) has three activity types for organization directory resyncs: `org_directory_resync_started`, recorded when a resync was started asynchronously, `org_directory_resync_completed` for a successful finish, and `org_directory_resync_failed` for a failure. All three carry `resync_uuid`, a string holding the UUID that identifies the resync run, and it is not marked optional. Take the value from the started entry and look for a completed or failed entry with the same one. The started activity alone does not report the outcome.